**Q: I assumed a math exit ticket from Anthropic's `k12-lesson-plan-creation` skill would be a medium-difficulty check. Is that how it works?**

No. Before writing practice problems, the skill has Claude enumerate the standard's structural cases, from the baseline case every student must clear to the structurally hardest one that students most often get wrong. The exit ticket must be that hardest enumerated case, never a mid-difficulty stand-in. For grades K–2, this means a start-unknown or change-unknown problem. The exit ticket is the last phase of the Lesson Sequence, pulled in with `from_shared:exit_ticket` under its phase header, and the case it carries is named for the teacher in `shared.exit_ticket.teacher`.